**Q: I'm a .NET developer and new to Zoom's Video SDK. What's the shortest C# code that gets me into a session on Windows?**

A: The video-sdk/windows skill in the partner-built Zoom plugin (in the anthropics/knowledge-work-plugins repository) gives this C# quick start for the Zoom Video SDK for Windows:

```csharp
using ZoomVideoSDK;

var sdkManager = new ZoomSDKManager();
sdkManager.Initialize();
sdkManager.JoinSession("my-session", "jwt-token", "User Name", "");
```

There are three steps after the `using` line. You create a `ZoomSDKManager`, call `Initialize()` on it, and then call `JoinSession`. The strings passed to `JoinSession` are placeholders, so replace `"my-session"`, `"jwt-token"` and `"User Name"` with your own session name, JWT token and user name. The example passes an empty string as the fourth argument.